**I'm new to MCP and keep seeing references to its Security Best Practices guidance. Who writes that, and do they talk to the wider security world?**

Authoring and reviewing entries in the Model Context Protocol (MCP) Security Best Practices guidance is in scope for the MCP Security Interest Group, a community group that is open to anyone. As part of that documentation work, the group liaises with external bodies such as OWASP GenAI and CoSAI on MCP-specific content. One limit applies: product-specific hardening guides, meaning step-by-step configuration for an individual host application or cloud platform, are outside the group's scope. If you'd like to help with the best practices entries, the group gathers in `#security-ig` on the MCP Contributors Discord.